**Approving or accepting a server's request from the terminal**

To say yes to a request from an MCP server in the terminal Inspector, fill in the form and submit it. What the form contains tells you which request it is. Fields for text, model and stop reason, placed under a display of messages, a system prompt and a token budget, mean a sampling request (`sampling/createMessage`), and submission counts as approval. Fields generated from a schema that the server supplied, laid out like a tool's input form and able to include multi-selects, mean a form elicitation, and submission counts as acceptance. Both dialogs belong to the MCP Inspector TUI.